Sales made through services such as Shopify, PayPal, Stripe, and Square can be brought in by working with Claude, and Claude can also be asked to help link bank accounts and cards. Both steps come after the user has connected their QuickBooks account. They are part of setting up the Intuit QuickBooks plugin in Claude, which users in the United States can get on any Claude plan for web and desktop.